**Decision guide: does the Twilio plugin for Claude Code list your task?**

The Twilio plugin on the Claude plugin marketplace names a specific set of jobs. A developer working in Claude Code can check a planned task against them as follows. Every capability below is a claim from the plugin's marketplace listing.

*If the task is sending messages,* check the channel. The listing names four: SMS, WhatsApp, RCS and Twilio Email.

*If the task involves phone calls,* both directions are named, since the plugin is said to support making calls and receiving them. Building voice AI agents is listed as a further voice capability.

*If the task is confirming who a user is,* the listing says that the plugin helps verify users with OTP, meaning a one-time password.

*If the task is registration,* two kinds appear. The plugin is said to help developers get through A2P 10DLC registration (application-to-person messaging on 10-digit long codes) and toll-free registration.

*If the task uses a Twilio product that is not in the list above,* look at the stated scope of Twilio Skills, the procedural guidance for AI coding agents that comes with the plugin. The listing gives that scope as "SMS, Voice, WhatsApp, Verify, SendGrid, Compliance, and 30+ products." Six areas are named individually in that sentence, and the rest are given only as the figure 30+.